**Reusing a webhook allowlist on a file server**

Copying the Anthropic entries from a webhook or connector allowlist (`160.79.104.0/21` plus `153.61.216.0/21`) onto a server that Anthropic fetches files from leaves one range uncovered. Such a fetch may arrive from `160.79.104.0/21`, which the copied list admits, or from `153.61.208.0/21`, which it doesn't. Anthropic lists this traffic as file downloads. A rule for the outbound range `153.61.208.0/20` contains both `153.61.208.0/21` and `153.61.216.0/21`.